An auditor reviewing a manufacturer's gateway has two questions about signing keys. Where does the gateway fetch them from, and does it stop accepting tokens the moment the signer withdraws all of them?

The gateway follows the Claude Tag Custom Gateway sample (anthropics/claude-tag-wif-gateway-sample on GitHub), where both points are known limitations, deliberately accepted, to be reviewed before any production use.

First, the key-set URL named by the issuer's discovery document is fetched wherever it points, on any HTTPS host. It is not pinned to the issuer's own host.

Second, an issuer emptying its published key set does not take effect at once. Previously fetched keys keep verifying tokens until they reach the key age limit, one hour after the last successful fetch (`MAX_KEY_AGE_SECONDS`). That issuer's tokens then get 503 until it publishes a usable key.